**Q: Before I write a pile of table code with the `docx` library: what belongs on the table, and what belongs on each cell?**

The `docx-js.md` tutorial in the resume-generator demo of anthropics/claude-agent-sdk-demos splits it this way. Widths go in both places for compatibility: a `columnWidths` array on the table and a `width` on each cell. Borders go on cells rather than on the table. Margins go at table level, which gives consistent cell padding without repeating it per cell. Every cell needs at least one Paragraph.

```javascript
const tableBorder = { style: BorderStyle.SINGLE, size: 1, color: "CCCCCC" };
const cellBorders = { top: tableBorder, bottom: tableBorder, left: tableBorder, right: tableBorder };
const cell = (text) => new TableCell({
  borders: cellBorders,
  width: { size: 4680, type: WidthType.DXA },
  children: [new Paragraph({ children: [new TextRun(text)] })]
});

new Table({
  columnWidths: [4680, 4680],
  margins: { top: 100, bottom: 100, left: 180, right: 180 },
  rows: [new TableRow({ children: [cell("Left"), cell("Right")] })]
})
```